**An empty note is a no**

A construction firm's upload of its cost-estimating plugin timed out. The recovery code lists the versions and finds a newer one whose note field is blank. Three jobs share the key, and the code currently assumes that anything recent came from the current run.

The Plugins API on Claude Platform calls for the opposite default. When you check whether an upload was stored and the version's `release_notes` is `null`, or you cannot tell ownership for another reason, treat the plugin or version as not yours.

After Create a version, this means sending the upload again when none of the newer versions is yours. If the first attempt is stored after all, the plugin ends up with two identical versions. After Create a plugin, it means handling `409 plugin_name_taken` as an ordinary name conflict. Giving each build its own `release_notes` value lets later checks reach an answer.